**Hourly job or rapid burst?**

Kwame analyzes a long shipping contract with Claude on Amazon Bedrock. His scheduler sends one question about the contract every hour, ten questions in total, and he wants to stop paying for repeated work on the same text.

Prompt caching reuses Claude's computational work on content that was sent before, but timing matters. According to the Claude Academy course "Claude with Amazon Bedrock", the cache lives for 5 minutes. The feature is therefore most beneficial for conversations or workflows that make multiple requests with overlapping content within a short timeframe.

An hourly gap is far longer than that lifespan, so Kwame's schedule leaves nothing in the cache to reuse. He regroups the ten questions into one quick run. The first request writes the work on the contract to the cache, and the requests right behind it can read that work.